**Question:** I'm building a little trip-planning assistant, and people ask things like "good coffee near me." Does the Claude API's web search have any way of knowing where the person is, or do I have to work it into the prompt somehow?

**Answer:** There is a dedicated field for it. The web search tool `web_search_20250305`, defined with the name `web_search` in the Claude API beta Messages endpoint (`POST /v1/messages`), accepts an optional `user_location` object of type `BetaUserLocation`. It holds parameters describing the user's location, and they are used to provide more relevant search results. The object goes in the tool definition itself, next to `type` and `name`. Because `user_location` is optional and may also be null, web search can be defined without it.